After some weeks away from a client's project, a freelance web developer reopens an old Claude Code conversation with `claude --resume <session-id>`. It had ended in the `auto` permission mode, yet it doesn't come back that way, although his other resumed sessions kept their modes.

Claude Code attaches a condition to `auto`. A session that ended in `auto` resumes in `auto` from the terminal only when the account still meets the auto mode requirements, so having used the mode earlier in that conversation isn't sufficient. His account's eligibility is the thing to check. The rule covers `claude --continue`, `claude --resume <session-id>`, and `claude --resume <name>` when the name matches one session, each run without `-p`. To choose the mode himself, he can pass `--permission-mode` on the resume command, which overrides the restored mode.